Adaptive thinking has to be switched on explicitly for Claude Opus 4.8. A Claude API request to this model enables it by including the following setting:

```text
thinking: {type: "adaptive"}
```

Without that setting, thinking is off on Claude Opus 4.8. Once it is enabled, how often the model thinks can be steered through the prompt.